A customer experience lead wants to know where her company's online purchase flow falls short, but she has no record of why buyers end up needing a person. Anthropic gathers that information from its buying agent, the sales chat built on Claude Managed Agents (beta). Carl Johnson, a sales development leader at Anthropic, explained on September 30, 2026 that each time the agent passes a buyer to a rep, it explains why, and the team treats every such escalation as feedback. Early on, most of the reasons were things customers couldn't yet do on their own with Anthropic's self-service products. Those reasons shaped how the team improves the experience. Johnson reported that the share of conversations needing a person to help close the deal had fallen by about half.